`scheduledTasksEnabled` is a boolean managed-configuration key in Claude Desktop on 3P, named "Allow scheduled tasks" in the app and available since version 2.110.0. It controls whether scheduled tasks are allowed. When the key is off, scheduled tasks stop running, and neither users nor Claude can create new ones. Sessions also start without Claude Code's own scheduling tools, such as the `/loop` command.